**How can I tell whether NodeLocal DNSCache is on before I fill in the sandbox chart's `gke` value?**

Make two checks on your GKE Standard cluster. The `gke` DNS setting of the `cma-sandboxes` Helm chart for self-hosted Claude Managed Agents (beta) depends on both the provider and the cache.

First, open the cluster's page in the Google Cloud console and read the **DNS provider** field. If it shows Cloud DNS, the cache doesn't change the value that you set. If the cluster is on kube-dns, list the system pods:

```bash
kubectl -n kube-system get pods
```

When `node-local-dns` pods appear in the output, the cluster is running NodeLocal DNSCache. A kube-dns cluster without the cache needs no `gke` setting.